**How do I use Claude Approvals without losing automatic Code Reviews?**

List the `claude/code_review` classifier in a policy rule that covers the changed files, for example under the rule's `advisory` key in `.claude/approvals.yml`:

```yaml
version: 1
mode: observe
rules:
  - purpose: "A change takes two people, and Claude doesn't approve."
    paths: ["**"]
    verdict: { claude: comments, seats: 2 }
    advisory: [claude/code_review]
```

Here `paths: ["**"]` matches every file. Without such a rule, automatic reviews from Code Review, the Claude Ship agent that reviews GitHub pull requests, normally stop when each changed file is under a directory with a policy file, in observe mode as well as under enforcement. Approvals (public beta, Team and Enterprise plans) bills usage credits, by tokens, for the Code Reviews that a policy starts.